**My manual Claude tool loop works fine. What would moving to the SDK's tool runner really change?**

Mostly the code. Consider a Python calendar agent on `claude-opus-5-6` with two tools, `create_calendar_event` and `list_calendar_events`, asked to check a Monday's schedule and book a conflict-free planning session. Written with a manual `while` loop or with the beta tool runner (`client.beta.messages.tool_runner()`, the SDK helper that runs the loop), the example's output is identical: it finds the 2pm to 3pm meeting and books 10am to 11am.

The tool runner version is roughly half as many lines and contains no manual loop. Each tool's schema also sits beside its implementation, since the `@beta_tool` decorator derives it from the function signature.